**`server_error` and the other redirect error codes**

`server_error` on a Claude Platform OAuth (beta) redirect means that `auth.claude.com` failed to process the authorization request, and the remedy is to ask the person to try again. Like `access_denied`, which reports that the person declined or can't approve the request, it is a standard OAuth 2.0 error from RFC 6749. Every error sent to an app's redirect URI follows that standard, with one exception: `user_profile_already_linked`, which RFC 6749 doesn't define.